**Isn't `usage.input_tokens` the full input count for a Managed Agents thread? Also, my code crashes on `cache_creation` for some threads.**

`usage.input_tokens` is only one part. A thread's total input in the Managed Agents beta API is the sum of four fields: plain input, cache reads, 5-minute cache writes and 1-hour cache writes. The crash happens because `usage.cache_creation` is `None` on threads with no cache activity, so check it before touching the two write fields. In Python:

```python
def total_input(u):
    cache = u.cache_creation
    return (
        u.input_tokens
        + u.cache_read_input_tokens
        + (cache.ephemeral_5m_input_tokens if cache else 0)
        + (cache.ephemeral_1h_input_tokens if cache else 0)
    )
```

Pass it a thread's `usage` object, for example `total_input(thread.usage)`.